A platform administrator at a logistics company has created a bucket, checked the account number twice and still can't register it with Anthropic. The response is HTTP 400 with `grant_required` in `error.details.error_code`, and he is about to rewrite the request for a third time.

Rewriting it won't help. He is using the Claude API's Create External Storage endpoint (`POST /v1/organizations/external_storage`, in beta, with the header `anthropic-beta: efs-2026-10-01`), which registers a bucket in the organization's own cloud account. The code `grant_required` means that Anthropic has not approved External Storage at one of three levels: for the organization, for the Workspace or, when the storage is bound to a user profile through `user_profile_id`, for that user profile. The fix is to contact his Anthropic account team about the missing approval.